**Q: Do I need to configure tool permissions separately for each agent that a Claude Code dynamic workflow spawns? There could be dozens of them, and I don't write the script myself.**

A: No per-agent setup is needed. A dynamic workflow is an orchestration script that Claude writes and the runtime executes, and the subagents it spawns run in `acceptEdits` mode and inherit the `allowed_tools` allowlist you configured for the Agent SDK session. With this Python configuration, the spawned agents work from the same list:

```python
ClaudeAgentOptions(
    allowed_tools=["Read", "Write", "Edit", "Glob", "Grep", "Workflow"],
)
```

Choose that list with the subagents in mind, because it covers them too. Non-interactive runs also auto-allow read-only commands outside the list and deny the rest. The feature requires Claude Code v2.1.154+, bundled with SDK 0.2.90 and later.